**I've got a pile of shaky, grainy old clips and I'd love to have my AI agent clean them up. Is there anything in the Claude marketplace for that?**

Yes. AI Video Enhancer Studio is a plugin listed in the Claude marketplace, and it lets an AI agent use the AI Video Enhancer Studio software on your Windows PC. The listing names four kinds of work on videos: upscaling, stabilizing, denoising and frame-rate conversion. For your clips, stabilizing deals with the shake and denoising deals with the grain, while upscaling raises the resolution and frame-rate conversion changes the number of frames per second. Check your hardware first, because the listing describes this work as done on an NVIDIA RTX GPU.